**Platform, beta header, ZDR status for workload authorization grants?**

Workload authorization grants (WAG), which let a Claude Managed Agents agent authenticate to an MCP server as itself, are supported on the Claude API in beta. Requests use the beta header `managed-agents-2026-04-01`:

```
anthropic-beta: managed-agents-2026-04-01
```

Your organization also has to request access to WAG.

For zero data retention (ZDR), the answer is that the feature is not eligible. A single exception exists: self-hosted Managed Agents under Legacy ZDR. Keep in mind that Managed Agents sessions are stateful resources, so their transcripts persist until you delete them.